**Q: Am I right that changes made in the ACME Tickets merchant portal (anthropics/commerce-agents) affect the same seats that buyers see on the storefront?**

Yes. In the ACME Tickets entertainment demo, the portal applies its changes to the seats the storefront sells, because both sides run over one ticketing engine. The portal shows each event's pacing, meaning how its ticket sales are progressing, and it can stage three kinds of change: hold releases, which put held seats on sale, price moves and promotions. A staged change appears on a preview card first, and the portal applies it from that card. Releasing promoter-hold seats on a tier, for example, makes those seats available to storefront buyers once the release is applied.